**`claude agents --json` shows my named session twice after I pressed ←. Did I start two?**

If you are running a Claude Code release older than v2.1.246, the extra entry may be a known listing problem. Pressing `←` backgrounds a conversation, moving it into agent view, the research-preview screen that lists your background sessions. Before v2.1.246, when the session had a name, the terminal where you pressed `←` could appear in this command's output as a second session under the same name:

```bash
claude agents --json
```

Claude Code v2.1.246 fixed it, so that a named session is listed once after you background it. Check which version you are running before treating the duplicate as a separate job.